Covering for a colleague on leave, an attorney needs the full picture of an unfamiliar dispute and hopes it sits in one file. For matters opened with `/matter-intake`, a skill in the litigation-legal plugin of anthropics/claude-for-legal, that file is `matters/[slug]/matter.md`, where the slug is the matter's short identifier. Its narrative captures what the structured log row cannot.

The template opens with a work-product header that differs by role, followed by the matter name, slug, opened date, role and status. Its sections come next:

- Identification
- Conflicts
- Risk triage
- Materiality
- Outside counsel
- Internal owners
- Legal hold
- Key dates
- Initial theory
- Open questions
- Seed documents

Open questions holds anything not yet known that matters. Seed documents is a table listing each document, such as the complaint, with its path or "not yet shared".